**Q: A teammate says CORS errors to `log-external-gateway.zoom.us` can be ignored in every situation, no matter what else is happening in a Zoom Video SDK app. True?**

That overstates it. The Video SDK web troubleshooting guide in the partner-built Zoom plugin (anthropics/knowledge-work-plugins) attaches a condition in its advice on custom waiting room flows: "Treat as noise unless accompanied by actual join or media API failures." So when the session joins and the media calls succeed, the repeated CORS 531 errors in the console can be left alone, since the guide rates them as usually telemetry-only and not blocking the core session or media. When a join or a media API call is failing as well, the advice to dismiss them no longer applies.